Noor notices that Claude, while fixing a failing check on her pull request unattended, wasn't able to search the web for the error message. That is by design during a Claude Code watch, the ongoing work started by `/ship` or `/steward`. When Claude acts without a message from her, Claude Code limits its `gh` and `git` commands to a short list and refuses tools that the watch doesn't need, such as connectors, `WebFetch`, and `WebSearch`. Typing `/ship terms` while the watch runs shows these limits.

They don't always hold. In a terminal session, if she types a message while Claude is idle, the limits are off while Claude answers it. They're also off while Claude handles a background task's result that arrives during that time. In auto mode, Claude may then be allowed to merge.